**Glean Model Hub is the part that decides which model handles each task, correct?**

That job belongs to a different component. According to Glean's listing in the Claude Marketplace, Glean Model Hub provides access to Claude models, while Glean Intelligence is what matches tasks to models. Glean Intelligence makes that match based on two factors, performance and cost, and it also gives teams visibility into AI usage. The listing groups both components under one capability, "Get the right model for each task." Model Hub makes the Claude models available inside Glean, the context platform for enterprise AI, and Glean Intelligence pairs the work with a model.